Anjali Kaplan maintains an internal HTTP wrapper that a logistics company's engineers use for outside services. The wrapper forwards only headers on an approved list, and a colleague has asked her to support removing an agent's saved notes. She needs the header names and their types.

The call in question is the Claude API's beta Delete a Memory endpoint, `DELETE /v1/memory_stores/{memory_store_id}/memories/{memory_id}`. It defines three headers, each marked optional:

- `anthropic-version`, a string.
- `anthropic-beta`, an array of AnthropicBeta values.
- `anthropic-workspace-id`, a string.

Anjali adds all three to the list, modeling `anthropic-beta` as an array and the other two as single strings, none mandatory. Credentials travel separately: against `api.anthropic.com`, the documented curl example adds `Authorization: Bearer $ANTHROPIC_API_KEY`, so she lets that header through as well.